Volunteers at a community theater use a Claude Opus 5.6 helper for showtimes and for building rehearsal schedules around twenty people's conflicts. To make showtime lookups snappier, the maintainer plans to end every user message with this line:

```text
Answer directly without deliberating.
```

That line steers adaptive thinking, the mechanism by which Claude judges whether a request deserves reasoning. It carries a cost: asking for less thinking can lower quality on tasks that need it, and the rehearsal schedules are such a task. Because the line steers one turn at a time, he can attach it to the lookups only, then compare answer quality with and without it before release.

Model choice matters as well. On Claude Sonnet 5.6, requesting a direct answer can cause mistakes in multistep calculations. On Claude Fable 5.2, Claude Sonnet 5.5 and Claude Haiku 5.5, a prompt doesn't reliably reduce thinking; lower effort instead.